**Q: What do I actually get back when I validate a plugin marketplace zip with Claude, and can I look the result up again next week?**

You get a `PluginMarketplaceValidationReport`, whose `type` is always `plugin_marketplace_validation_report`. It answers three things: whether `marketplace.json` is well-formed, which plugins a synchronization into claude.ai would skip and for what reason, and which plugins carry warnings.

Looking it up later isn't possible. Validate Plugin Marketplace Archive, part of the Claude Plugins API for Claude Enterprise organizations, hands back a report and keeps no object, so nothing in it is retrievable afterwards. The call leaves no entry on the Compliance API activity feed either. Save the response body yourself if you want it next week.